**When I tap the voice icon in Claude, which model am I actually talking to?**

Voice mode, the beta feature for spoken conversations with Claude on all plans, begins with whichever model you last used in text chat, for example Sonnet, Opus, or Haiku. It then automatically switches to the latest generation of that model. If your last typed chat used Sonnet, for instance, voice mode uses the newest Sonnet generation.

Your plan determines which models are available in voice mode, and Claude Fable is not currently offered there. To use a different model, tap or click the model selector during the conversation.